Fiscal.ai is a plugin listed in the Claude marketplace, at claude.com/marketplace/plugins/fiscal-ai. According to its listing, it provides financial data and research about public companies, and that material is source-linked, meaning it is tied back to where it came from. The plugin delivers this data through the production Fiscal.ai MCP. The listing page offers an "Add to Claude" link for adding the plugin.